Before filing a bug report with Anthropic about a Claude API failure, collect the identifier of the call in question and put it in the report. Python developers can get it without reading any headers themselves, since the Anthropic SDK fills it in from the `request-id` header on each response object. The property to print or write to your logs is `_request_id`.

```python
message = client.messages.create(
    model="claude-opus-5-6",
    max_tokens=1024,
    messages=[{"role": "user", "content": "Hello"}],
)
print(message._request_id)
```